`display_name` is a read-only attribute on each skill that the `anthropic_beta_skills` data source returns in the Anthropic Terraform provider (public beta). It is a human-readable, single-line label with a maximum of 255 characters, and it is not unique. The attribute is always set: when no label is given at creation, it is derived from the `name` in the SKILL.md frontmatter.

```hcl
data "anthropic_beta_skills" "all" {}

output "labels" {
  value = [for s in data.anthropic_beta_skills.all.items : s.display_name]
}
```